**One missing line that ends a slow tool call early**

This first result reads like a progress note, yet the Claude API takes it as the call's final result:

```json
{
  "type": "tool_result",
  "tool_use_id": "toolu_07",
  "content": "Backup started and still running."
}
```

When the backup finishes, its outcome can't be sent for `toolu_07`, because the call has already ended and takes no late results. The block lacks a `status`. For a custom tool on a model that supports async tools, adding `"status": "running"` to that first result keeps the call open.